**Is there a way to compute the real per-token price our organization paid for Claude last month from our own data?**

Yes, if you hold a credential for the Usage and Cost Analytics API (individual accounts have none). Read spend and token counts over the same date range, then divide:

```
GET /v1/organizations/analytics/cost    -> amounts, in cents
GET /v1/organizations/analytics/usage   -> token counts
```

Each cost amount divided by its matching token count gives an effective realized rate. Put both ends of the range on UTC midnights, group both reads by `model` and `service_tier`, group `/cost` by `token_type` too, and drop the `priority` rows, whose token cost reads zero. These calls are report reads that consume no tokens. On seat-based Claude Enterprise plans both endpoints reflect usage credits only, so rates may not be derivable there.